**Writing a runbook for a KMS key swap: what opens it and what closes it?**

*Amazon S3 bucket, customer-owned storage for Enterprise Frontier Safeguards (beta) on Claude Platform. We created the IAM roles with our own tooling. I had "create permissions for the new key" as step one.*

Move that down a line. The runbook opens with deleting the existing External Storage, which is the bucket's registration with Anthropic. The AWS work sits in the middle: let every role except `media-erasure` use the new key, let Amazon S3 call `kms:GenerateDataKey` in the new key's policy, and set the bucket's default encryption to the new key by its key ARN. It closes with registering the bucket again and activating it. Setups with fixed role names, such as `anthropic-efs-ingest`, need a new bucket instead.